A plant's HR coordinator must eliminate several positions and has booked time with an employment lawyer. He worries that he will not know what to ask.

The termination-review skill in Anthropic's employment-legal plugin addresses this. When a user configured as Non-lawyer has not had an attorney review the termination, Claude supplies a brief, and its last item is what to ask the attorney. The skill suggests four questions:

1. Is this a clean termination?
2. Is more documentation needed first?
3. Does the release, usually required when severance is paid, need specific language?
4. Do decisional units need to be staggered?

The last question bears on his case. The skill asks early on whether other employees are being terminated as part of the same decisional unit or program, because that is relevant to group-termination release rules.